**One parser for several organization activities**

Code that reads directory sync, discoverability, domain, single sign-on enforcement, single sign-on routing and Microsoft Entra tenant activities from the Claude Compliance API feed (`GET /v1/compliance/activities`) can handle a shared set of fields once. The one required field in that set is `actor`, which may be an `APIActor`, a `UserActor`, an `UnauthenticatedUserActor` or any of 9 further types. The activity's name, for example `org_entra_tenant_linked`, is the default value of `type`. The strings `id` and `created_at` may be absent, while `organization_id` and `organization_uuid` may be absent or null.